**Questions and answers on maintaining Claude organization instructions**

Organization instructions are the custom instructions that Owners and Primary Owners on Claude Team and Enterprise plans set for the whole organization. Claude follows them in chat, Claude Cowork, and Claude Code.

*Why does length matter?*
The instructions go along with every message sent by everyone in the organization. Shorter text helps keep conversations efficient, so the aim is direct, specific guidance without lengthy explanations.

*How often should the text be revisited?*
Regularly, and as the organization's needs change. An instruction that is no longer relevant should come out, since dropping outdated lines keeps Claude's responses focused.

*What can go wrong when a new line is added to older ones?*
The new line may contradict something already there. If two organization instructions conflict, Claude may not reliably follow either of them. Reading the instructions as a whole catches these inconsistencies.

*Must the organization's text cover every person's preferences?*
No. Each user can set individual user instructions, which apply only to that user's conversations. Those remain in effect for whatever the organization instructions leave unaddressed. If the organization says nothing about response length, for instance, a user's own preference on length still applies.

*How are organization instructions removed altogether?*
An Owner or Primary Owner goes to the Organization instructions section, empties the text area, and clicks "Save changes."